To follow a session through the Claude API's beta webhooks, an application matches each occurrence to its own event data type. A new session corresponds to `BetaWebhookSessionCreatedEventData`, a pending one to `BetaWebhookSessionPendingEventData` and a running one to `BetaWebhookSessionRunningEventData`. Going idle maps to `BetaWebhookSessionIdledEventData`, while a session that requires action maps to `BetaWebhookSessionRequiresActionEventData`. Updates, archiving and deletion are covered by `BetaWebhookSessionUpdatedEventData`, `BetaWebhookSessionArchivedEventData` and `BetaWebhookSessionDeletedEventData`, in that order.